The label `anthropic.com/role=server` selects the server's Deployment in the `cma-server` namespace of a self-hosted Claude Managed Agents installation on Kubernetes. A rollback uses it to store the Deployment's name in a shell variable:

```bash
server=$(kubectl -n cma-server get deployment -l anthropic.com/role=server -o jsonpath='{.items[*].metadata.name}')
echo "$server"
```

The `echo` confirms the result. When it prints nothing, check that `kubectl` points to the right cluster.